At a scheduling-software vendor, Amara tracks which customer supplied which encryption key in a shared spreadsheet. She would rather have that ownership recorded with the key itself.

Create External Key in the Claude API (`POST /v1/organizations/external_keys`) records it through a user profile, which represents one of your customers. Passing that profile's ID binds the key to it:

```json
{
  "provider_config": {
    "kms_arn": "arn:aws:kms:us-east-1:111122223333:key/abcd1234-5678-90ab-cdef-000011112222",
    "type": "aws"
  },
  "user_profile_id": "uprof_01SDCCSbTxrXDpWc1phhtcfK"
}
```

The ID carries the `uprof_` prefix, and the response returns the same `user_profile_id`, so Amara can confirm the binding. The binding cannot be changed later, and a bound key attaches only to a Workspace with the same user profile. She should omit the field only for her organization's own key, never a customer's, because it can't be added afterwards. A missing or inactive profile returns HTTP 400 with `user_profile_not_found`.